**I assumed `GET /v1/organizations/analytics/projects` returns every project we have. Half our long-running teams are missing from it. What gives?**

That endpoint in the Claude Enterprise Analytics API covers only projects in claude.ai's new projects experience, and only those with activity in the period you request. Classic projects, the other kind, come from a different call, Get Chat Project Usage, which lists classic projects that had chat activity in the period. If your long-running teams still work in classic projects, look for them there. Both calls put the ID in `project_id` and need the Analytics API turned on plus the `read:analytics` scope. The IDs then work with the project tag endpoints, which are in beta (header `ce-project-tags-2026-10-09`).